**Q: A colleague told me that Meeting Memory by Grain can bring up meeting history even when I haven't asked about meetings at all. Is that true?**

Yes, that matches the description of the plugin's heads-up component. The Claude marketplace listing for Meeting Memory by Grain says heads-up gives the user a heads-up from Grain meeting history "even though they didn't ask about meetings." There is a condition attached: the user's work has to name a specific person, company, account or project. The listing mentions emails, docs and drafts in describing when heads-up is used. This differs from components such as prep-me, which is meant for when the user asks for prep or a briefing.